**`tool_result` blocks for unexecuted batch calls**

A `tool_result` is owed for each member call in a batch, meaning several browser actions that Claude requests in one turn of the browser use tool (`browser_toolset_20260801`). When one action fails, the calls your executor skipped afterward each get an error result:

```json
{
  "type": "tool_result",
  "tool_use_id": "toolu_01FkP8rTz6uYh2mNq4LsXw7v",
  "toolset_name": "browser",
  "is_error": true,
  "content": "Not executed: an earlier action in this turn failed."
}
```

Any member `tool_use` from an earlier turn that lacks a matching result makes the Claude API return `invalid_request_error`.